# Code review: a Claude Code status line script for cache hits and window usage

The author wants a Claude Code status line, the bar that prints a script's output from session JSON on stdin, to show tokens read from cache, fresh input tokens, and how much of the model's full context window is used.

```bash
#!/bin/bash
input=$(cat)
CACHED=$(echo "$input" | jq -r '.context_window.current_usage.cache_read_input_tokens')
FRESH=$(echo "$input" | jq -r '.context_window.current_usage.input_tokens')
PCT=$(echo "$input" | jq -r '.context_window.used_percentage')
echo "cached $CACHED | fresh $FRESH | ${PCT}% of model window"
```

**Good choice of object.** Separating cache hits from fresh input is the purpose of `current_usage`. Beside `input_tokens` and `cache_read_input_tokens` it has `cache_creation_input_tokens` for tokens written to cache and `output_tokens` for generated output. The combined totals can't give that split.

**Bug: empty states.** `current_usage` stays `null` until the conversation has an API response, so this script prints the word `null` at startup. Following `/compact`, the object is `null` or all zeros until the next API call. Both cases should be handled as empty.

**Bug: wrong label.** In a local session, `used_percentage` is measured against the auto-compact window unless auto-compact is off. The label promises the model's window, which calls for `total_input_tokens * 100 / context_window_size`.

Suggested revision:

```bash
#!/bin/bash
input=$(cat)
CACHED=$(echo "$input" | jq -r '.context_window.current_usage.cache_read_input_tokens // 0')
FRESH=$(echo "$input" | jq -r '.context_window.current_usage.input_tokens // 0')
PCT=$(echo "$input" | jq -r '.context_window.total_input_tokens * 100 / .context_window.context_window_size' | cut -d. -f1)
echo "cached $CACHED | fresh $FRESH | ${PCT}% of model window"
```

The `// 0` fallback turns the `null` case into zeros, so both empty forms print the same line.